**CA reuse under "Your own CA"**

Reuse means deploying a Claude Enterprise MCP tunnel install with a certificate authority (CA) that you made earlier for this same option. Two conditions apply: the CA is active on the tunnel, and the setup component hasn't refused it. Several clusters sharing one CA is a typical case. When both conditions hold, take the existing `ca.crt` and `ca.key` and leave out two steps, creating a CA and adding it to the tunnel. After setup, delete your working copy of `ca.key`, and keep the copy in `data/own-ca` on Docker Compose.